Guides at a hiking-tour operator mostly ask their assistant to find one particular trip, and only now and then want the whole week listed. Nothing else in the hosted calendar should be reachable, and the rarely used action needn't be described to Claude from the start.

A mixed `mcp_toolset` covers this in the MCP connector (beta, Messages API), which attaches remote Model Context Protocol (MCP) servers. `enabled` turns a tool on or off. `defer_loading: true` keeps its description from the model initially and is used with the tool search tool.

```json
{
  "type": "mcp_toolset",
  "mcp_server_name": "google-calendar-mcp",
  "default_config": {"enabled": false, "defer_loading": true},
  "configs": {
    "search_events": {"enabled": true, "defer_loading": false},
    "list_events": {"enabled": true}
  }
}
```

`search_events` is on and overrides the deferral. `list_events` is on and inherits `defer_loading: true` from `default_config`. All remaining tools are disabled.